The page claude.ai/customize/connectors is where you add connectors on Claude.ai, and those connectors carry over to Claude Code. They load automatically in the Claude Code CLI, on the condition that you sign in with the account that added them. This is one of the ways Claude Code connects to Model Context Protocol (MCP) servers, alongside the `claude mcp` commands.